**Levels and Its Connector for Claude**

Levels is a service that ties together three kinds of personal health information: readings from a continuous glucose monitor, food logs and lab results. The purpose of linking them, by Levels' own description in the Claude marketplace, is to let a person see how their choices affect their metabolic health.

The Levels connector carries that information into Claude. It appears in the Claude marketplace at claude.com/marketplace/plugins/levels, under the summary "Use your Levels glucose, meals and lab data in Claude, and log from the chat." That summary names two activities. A user can ask about glucose, meal and lab data in plain language, and the same user can record new entries without leaving the conversation.

On the viewing side, the connector covers both short and long time spans. Daily stats describe a single day, and glucose readings and spikes are available alongside them. Long-range trends extend up to 12 months. The user can also see Zones, check-ins, and meals and other Logs, where a Log is Levels' word for a recorded entry such as a meal.

The listing also makes a claim about where explanations come from, under the label "Grounded answers." When the connector is used to explain a person's data, the listing says, the explanation draws on Levels' own blog and its biomarker guides.